**Q: We run overnight jobs with `CLAUDE_CODE_RETRY_WATCHDOG` set. When a job stalls on a usage limit, I'd like our status page to show which limit it hit and when it will clear. Does the TypeScript Agent SDK expose that?**

It does from version 0.3.348. That release of the Claude Agent SDK for TypeScript added a `usage_limit` field to `SDKAPIRetryMessage`. The field contains `rate_limit_type` and `resets_at`, which give your page the type of limit and its reset time.

`usage_limit` is sent while unattended retry mode, the mode tied to `CLAUDE_CODE_RETRY_WATCHDOG`, waits for a usage limit to reset. Check that the field is present on a retry message before you read from it.